The Users screen in the Microsoft 365 Admin Center is a real decision point when deploying the Claude Office add-in, according to the claude-for-msft-365-install setup wizard. If no configuration value varies per user, assigning the add-in to **Entire organization** is fine. If per-user extension attributes were written, each through an `az rest PATCH` call on a user, the add-in should go to **Specific users/groups** matching exactly the users who were PATCHed. Anyone else would open the add-in with no config.